A partner at a growth equity firm has a call with a founder tomorrow morning and has barely opened the materials. His committee will also want answers about the opportunity later in the week.

The Claude Marketplace listing for Rogo, a finance research platform powered by Claude, describes this use under the heading "Prepare for critical decisions." It says Rogo helps users streamline deal work, diligence opportunities (that is, examine them closely before committing), answer investment questions and get up to speed before meetings. Getting up to speed applies to tomorrow's call. Diligencing the opportunity and answering investment questions apply to the committee discussion, and streamlining deal work applies to whatever follows if the firm proceeds. These are Rogo's claims as its listing states them.